# Comparison: where `permission_policy` appears in `anthropic_beta_agents`

In the Anthropic Terraform provider (`anthropics/anthropic`, in public beta), the `anthropic_beta_agents` data source returns agents as `items`, and each agent's tools appear under `items.tools`. Several blocks there carry a `permission_policy`, and their other attributes differ. The table compares four of them. Every attribute in it is read-only.

| Block under `items.tools` | Attributes |
|---|---|
| `mcp_toolset.default_config` | `enabled`, `permission_policy` |
| `mcp_toolset.configs` | `enabled`, `name`, `permission_policy` |
| `agent_toolset_20260401.default_config` | `enabled`, `permission_policy` |
| `custom` | `description`, `input_schema`, `name`, `permission_policy` |

**MCP default versus MCP list entries.** The block `items.tools.mcp_toolset.default_config` reports the resolved default configuration covering all tools from an MCP server. It contains only the Boolean `enabled` and the `permission_policy` for tool execution. Its sibling `configs` is a list, and each entry adds a `name` string to those same two attributes.

**MCP default versus agent toolset default.** The `default_config` of `agent_toolset_20260401` has the same pair of attributes as the MCP default, with the same description for the policy: "Permission policy for tool execution."

**MCP default versus custom tools.** For a custom tool, the policy can be absent when none was set, which means `always_allow`. The description of the MCP default's policy carries no such note.

**The shape of the policy.** Inside `items.tools.mcp_toolset.default_config.permission_policy` there are three read-only nested attributes, named `always_allow`, `always_ask` and `auto`, and the schema gives no fields within any of them. The policies of the other three blocks in the table list the same three attribute names.